**`RejectedExecutionException` after an early close**

`RejectedExecutionException` can surface from an async Claude API call when an Anthropic Java SDK client is closed while that call is still unfinished. The fix is a matter of order: wait for outstanding async calls first, and close the client afterward. For a single call, that means waiting on its future:

```java
CompletableFuture<Message> message = client.async().messages().create(params);
Message result = message.join();
// Close the client only after this point.
```